Developers who want extended thinking from Opus 4.6 or later, Sonnet 4.6 or later, or Fable / Mythos 5, 5.1 or 5.2 should not set a fixed number of thinking tokens. For these models the Claude API recommends the adaptive mode, whose setting carries a type and no budget. With the Python SDK, it is passed to `client.messages.create` as the `thinking` argument:

```python
thinking={"type": "adaptive"}
```

This mode is called adaptive thinking.